**Stopping every background agent from a permission prompt**

When an agent working in the background of Claude Code asks for permission, a user may prefer to halt all background agents instead of answering. Version 2.1.290 of Claude Code (October 5, 2026) put the reminder for doing that into the prompt itself. The key sequence shown there, which stops all background agents, is Ctrl+X followed by Ctrl+K.